**Q: Odd one. I'm streaming from Claude with the SDK's fallback middleware, there were still unused models in my list, and the stream just finished with a refusal. Shouldn't it have gone on to the next model?**

Not in every case. Client-side fallback, the beta SDK middleware on Claude Platform that retries refused requests on your listed models, has an extra requirement when streaming: it needs a credit token to continue. Some refusals come with no such token. When that happens, the stream ends in the refusal even though fallback models remain.

You have two ways to deal with it. Send the request again without streaming, or handle the refusal in your own code. The exact cases in which this occurs are documented per SDK in the client-side fallback reference.